A life science teacher's school covers cells late in the year, and borrowed lesson plans often assume her students studied them last week. Anthropic's `k12-lesson-plan-creation` skill avoids that assumption in the "Unit storyline context" section of its science plans, which runs 2–3 sentences.

When the teacher has said where the lesson sits in a unit, the section places it there, covering what students figured out last time and how today advances the explanation. When the teacher has not said, the lesson is written to stand alone and is connected by concept. It names the ideas it builds on and pairs with, as in "builds on what students know about living things; pairs naturally with cells whenever you teach them".

The skill's reason is that schools sequence topics their own way, so a placement guessed from the standards' canonical order is right only for schools that follow it.